The analyzer subagent for a categorization round in `/claude-api hillclimb` is spawned fresh and kept isolated, as the analyzer in an ordinary round is. It works on a Claude-powered app whose eval score has stopped improving. Its job covers every failure still left in the train split, the cases that are read while iterating. For each one it reads far enough into the transcript to identify the root cause, then assigns one of five buckets: artifact gap, grader disagreement, harness / infra, structural, or variance.